**Q: I'm setting up Group Policy for Claude Code on Windows. Do I create one registry value for each setting?**

No, the policy goes in as JSON in one value. Create a value named `Settings`, of type `REG_SZ` or `REG_EXPAND_SZ`, under this key:

```text
HKLM\SOFTWARE\Policies\ClaudeCode
```

The value's data is the managed settings JSON, with the same policy keys as a `settings.json` file. If you can't write the machine-level `HKLM` key, Claude Code also has an HKCU mechanism, which uses the same `Settings` value under a different key:

```text
HKCU\SOFTWARE\Policies\ClaudeCode
```

Claude Code reads either location at startup and checks it for changes every 30 minutes.